The **Keys** section at `claude.ai/admin-settings/api-access` is where a Compliance Access Key for Claude's Compliance API is created. Click **Create key**, give the key a name, select one or more scopes, and click **Create**. The full secret, which starts with `sk-ant-api01-`, is displayed only once. Copy it into a secrets manager, and never place it in source control or SIEM forwarder configuration.